**How can I tell whether Claude Desktop actually picked up the proxy variables I deployed?**

Check the logs. Get a zip file of Claude Desktop's logs, open `main.log`, and search for this text:

```
env from Claude Code managed settings
```

The matching line shows the names of your variables after the word `set`, so you can compare them with what you placed in the `env` block of Claude Code's managed settings for local Code tab sessions. When the search finds nothing, look at two things: the Desktop version, which needs to be v1.44121.0 or later, and whether your policy reached that computer. A change applies only after Desktop has been quit and reopened and a new local session started.